**Q: With `filesystem.default` set to `"allow"` in srt, the built-in mandatory deny paths still protect me, don't they?**

No. In Anthropic Sandbox Runtime (`srt`), `filesystem.default: "allow"` (macOS and Linux) keeps your `denyRead` and `denyWrite` lists in force, but the mandatory deny paths do not apply. You have to list whatever must stay as it is, such as the embedder's own settings, or the folder of a socket whose server runs what it is sent.

The option takes `"deny"` or `"allow"` and falls back to the top-level `default` option. It decides whether a path that no list names is writable. Reads are allowed under either value.